**List Agent Versions (Amazon Bedrock)**

List Agent Versions is a beta Managed Agents endpoint of the Claude API on Amazon Bedrock. It uses the HTTP GET method and returns the versions of a single agent, the one whose ID appears in the path:

```
GET /anthropic/v1/agents/{agent_id}/versions
```

Each call covers one agent only. The versions come back in the response's `data` array, and the results are paginated through the optional `limit` and `page` query parameters.